**Q:** Reading the Anthropic Rust SDK's code, I get the impression that a beta helper reuses its stable counterpart's name with "Beta" added. Is that the convention, and where do such helpers live?

**A:** Yes. In anthropic-sdk-rust, helpers for what is in beta are under `helpers::beta`, and one with a stable twin has the twin's name with `Beta`, as `BetaMessageStream` has. To find an item, follow the rule that a file's path is its module's path. The stream types are the exception: those in `src/helpers/messages`, and their beta aliases in `src/helpers/streams.rs`, are public in `streaming`. Code that several helpers share is kept in `src/helpers/internal/`.